**Q: Does Zoom's task manager sample get a separate webhook event for viewing, completing and deleting a task? I figured each would have its own.**

It doesn't. In task-manager-sample, as shown in the Zoom plugin's Team Chat samples reference, all three are handled under `interactive_message_actions`, and the prefix of `actionItem.value` decides which runs. A value starting with `view_task` calls `db.getTask`, one starting with `complete_task` calls `db.updateTaskStatus(taskId, 'completed')`, and one starting with `delete_task` calls `db.deleteTask`. Every branch gets the task ID from `actionItem.value.split('_')[2]`, the third underscore-separated piece. Here is the update branch:

```javascript
case 'interactive_message_actions': {
  if (actionItem.value.startsWith('complete_task')) {
    const taskId = actionItem.value.split('_')[2];
    await db.updateTaskStatus(taskId, 'completed');
    await sendStatusUpdate(toJid, accountId, taskId);
  }
}
```